**Q: Claude Campus Program: that's the student-led option, right?**

Right. Joining a Claude Campus Program lets participants lead student-driven AI initiatives with support from Anthropic. It is one of two leadership paths that Anthropic lists on the Claude Community page under the line "Build and lead the community you want to see." The other path is becoming a Claude Community Ambassador, which means building and leading the Claude Community in one's city. Both come with Anthropic's support, but the Campus Program centers on initiatives driven by students, whereas the Ambassador role is tied to a city.